**Update Deployment URL on Google Cloud (Anthropic managed)**

The beta Managed Agents Update Deployment endpoint is served from `claude.googleapis.com` on Google Cloud (Anthropic managed), at this URL:

```
https://claude.googleapis.com/v1/projects/$ANTHROPIC_GOOGLE_CLOUD_PROJECT/locations/global/workspaces/$ANTHROPIC_GOOGLE_CLOUD_WORKSPACE_ID/invoke/v1/deployments/$DEPLOYMENT_ID
```

The path is ordered as follows: the project, the location `global`, the workspace, the segment `/invoke`, and finally the API path `/v1/deployments/{deployment_id}`. `$DEPLOYMENT_ID` is the unique identifier of the deployment to update, where a deployment is a configured instance of an agent. The method is POST.